# Questions engineers ask about where Claude Tag identity tokens go

**Who receives the token?**
Only the destinations you connect in Claude Tag's **Federated agent access**: a gateway, AWS, Google Cloud or an authorization server. Anthropic sends the signed token nowhere else.

**What does a destination learn about us?**
It sees your organization ID and the agent ID. For requests that come from Slack, `slack_workspace_id` and `slack_channel_id` can also deliver your workspace and channel IDs.

**How is the destination named inside the token?**
The `aud` (audience) claim names it:

| Destination | `aud` value |
| :- | :- |
| Gateway | The registered HTTPS address, such as `https://gateway.example.com` |
| AWS | `sts.amazonaws.com` |
| Google Cloud | The workload identity provider's full resource name, such as `//iam.googleapis.com/projects/123456789/locations/global/workloadIdentityPools/claude/providers/agents` |
| Authorization server, issuer identifier entered | That identifier as entered, such as `https://auth.example.com` |
| Authorization server, issuer identifier left empty | The token endpoint URL exactly as registered, such as `https://auth.example.com/oauth2/token` |

**Can a gateway's address include a path or a custom port?**
No. The console takes only a bare host on the standard port, and it saves the address in lowercase.

**Can an authorization server's issuer identifier be on any host?**
No. It is an HTTPS URL on the same host as the token endpoint.

**If the audience matches, is the token ours?**
Not necessarily. A single issuer signs for all Claude Tag organizations, and `sts.amazonaws.com` is common to every organization's AWS tokens. An unexpired, correctly signed token with the right issuer and audience may come from another organization. The `sub` claim, or `tenant`, is what reveals the organization, so verifiers, trust policies and attribute conditions all need that check.